How long should the other side get to answer? Tomás, counsel at a software reseller, has three letters to send this week: one chasing an unpaid invoice, one giving a vendor the chance to fix a breach, and one telling a rival to stop using his company's trademark. The `demand-draft` skill in the litigation-legal plugin of Anthropic's claude-for-legal repository treats this response window as a question to settle per matter, asking what is reasonable given the claim. According to the skill, 14 days is common for payment demands, 30 days for cure, and 7 days for cease-and-desist. It adds a condition: the contract or protocol may set the window. So if the vendor agreement names its own cure period, the common 30-day figure may not be the one that applies. The window Tomás confirms drives the letter's compliance deadline.